**Firewall ticket: which hosts and paths does a Sign in with Claude pushed authorization request touch, and from where?**

Starting the sign-in involves one host, `https://auth.claude.com`, and two paths with different callers.

1. `/v1/oauth/par` receives a POST from your back end. This is the pushed authorization request (PAR) itself, which hands over the authorization values and returns a `request_uri`, a short-lived reference to them.
2. `/oauth/authorize` is opened by the user's browser. Your back end answers the button click with a 302 redirect to it, and the query string holds only `client_id` and `request_uri`.

These two paths cover the start of the flow only. Your back end contacts `auth.claude.com` again later to exchange the authorization code. Sign in with Claude is in beta, so endpoints and parameters can change.